**Undoing a misplaced cache marker in a message thread**

*Newbie mistake: I put `cache_control` on the wrong message block two turns ago. How do I take it off?*

Within that thread you can't. Continue requests in the message threads beta on the Claude API (`message-threads-2026-08-12`) can't send an earlier message again, so a breakpoint stays where you sent it, neither movable nor removable.

A new create request with the full conversation gives you a fresh layout. When you replay and you've been placing breakpoints on message blocks by hand, clear them from the earlier messages and keep one on the last block. That keeps the request within the limit of 4 `cache_control` breakpoints for a request with `thread`.